Get RBAC Group Default Claude Code Managed Settings is a Claude API beta endpoint that retrieves an organization's default Claude Code managed settings. The defaults matter in the `rbac_groups` managed settings mode, where they are received by members who belong to no RBAC Group in `rbac_group_order`, the organization's RBAC Group order.

```
GET /v1/organizations/claude_code/managed_settings/rbac_group_default
```